**Q: How does an OAuth token in a Managed Agents vault say which MCP server it belongs to? Is there a server name to match?**

The credential names its server by URL. In the Go SDK for Claude Managed Agents (beta), `anthropic.BetaManagedAgentsMCPOAuthCreateParams` sets `MCPServerURL` together with `AccessToken`, `ExpiresAt` and `Refresh`. That struct is the `OfMCPOAuth` variant of `anthropic.BetaVaultCredentialNewParamsAuthUnion`, which fills the `Auth` field:

```go
credential, err := client.Beta.Vaults.Credentials.New(ctx, vault.ID, anthropic.BetaVaultCredentialNewParams{
    DisplayName: anthropic.String("Alice's Slack"),
    Auth: anthropic.BetaVaultCredentialNewParamsAuthUnion{
        OfMCPOAuth: &anthropic.BetaManagedAgentsMCPOAuthCreateParams{
            MCPServerURL: "https://mcp.slack.com/mcp",
            AccessToken:  "xoxp-...",
            ExpiresAt:    anthropic.Time(time.Date(2026, time.April, 15, 0, 0, 0, 0, time.UTC)),
            Refresh:      refresh,
        },
    },
})
if err != nil {
    panic(err)
}
```

The `refresh` variable stands for an `anthropic.BetaManagedAgentsMCPOAuthRefreshParams` value, which holds the token endpoint, client ID, scope, refresh token and token endpoint authentication.